Facing an empty text file, a platform architect named Kofi knows that he can add his own checks to the company's automated security review, but he has no idea how to start sorting his thoughts into groups.

The documentation for the Claude Code Security Reviewer Action, a GitHub Action that uses Claude to review code changes for vulnerabilities, suggests three kinds of custom category. Technology-specific categories add checks for your own tech stack, and its example is "GraphQL Security". Compliance-focused categories add regulatory requirements, illustrated by "GDPR Compliance". Business-logic categories add domain-specific vulnerabilities, as in "Payment Processing".

Each category goes in the file as a bold header, written `**Category Name:**`, followed by bulleted checks, and the file's path is given to the `custom-security-scan-instructions` input. Kofi does not need all three kinds, since the documentation advises adding only categories relevant to the codebase.